# One forced advisor call, followed from request to bill

This walkthrough traces a single streaming Messages API request that uses the advisor tool, in beta under the `advisor-tool-2026-03-01` header. The executor is the model producing the answer, and the advisor is the stronger model it consults.

**Sending.** The request lists the `advisor_20260301` tool and sets `tool_choice` to `{"type": "tool", "name": "advisor"}`. Java and PHP spell the parameter `toolChoice`, while C# and Go use `ToolChoice`. The trip ends here with `400 invalid_request_error` if the executor model rejects forced tool use, or if thinking is the manual kind (`thinking: {type: "enabled"}`) rather than adaptive.

**Calling.** A `server_tool_use` block named `advisor` appears. At its `content_block_stop` the stream pauses, because the advisor's inference isn't streamed.

**Advising.** Typical output is 400 to 700 text tokens, or 1,400 to 1,800 with thinking. The request's top-level `max_tokens` doesn't limit it. Only `max_tokens` on the tool definition does.

**Resuming.** One `content_block_start` event brings the whole `advisor_tool_result`, with no deltas. The executor then continues and writes the full final output at its lower rate, which is where the cost saving arises.

**Reporting.** A `message_delta` event updates `usage.iterations`. The advisor's entry looks like this:

```json
{
  "type": "advisor_message",
  "model": "claude-opus-5-6",
  "input_tokens": 823,
  "cache_read_input_tokens": 0,
  "cache_creation_input_tokens": 0,
  "output_tokens": 1612
}
```

Executor entries have `type: "message"` and the same four token counts. The `model` field on the advisor entry names the model whose rates apply to it.